`subject_prefix`, on a Claude Workload Identity Federation rule, is an exact match unless its value ends in `*`. A rule that grants `org:admin` should match one exact workload identity. For GitHub Actions, pin it to a protected branch, such as `repo:my-org/my-repo:ref:refs/heads/main`. The wildcard form `repo:my-org/my-repo:*` also matches `pull_request` runs, including those triggered from forks, which lets anyone who can open a pull request against the repository mint an `org:admin` token.